Hand-writing JSON bodies is part of calling the Claude API with `curl`, and it can be avoided in a terminal workflow. Values can instead be passed as typed flags such as `--model` and `--max-tokens`, or the body can be sent as YAML on stdin. Results from list endpoints can also be paged through automatically. Both behaviors come from the `ant` CLI, Anthropic's command-line client for the Claude API.